A controller at a retail chain learns about cost overruns only after the books are finalized each month, when it is late to respond. He wants a shorter process and an earlier look at the numbers.

Anthropic's case study on Mercado Libre describes both outcomes. According to it, Claude Cowork, which most of Mercado Libre's finance team adopted within a month, shortened the monthly financial close by a third and improved internal reporting. The close is the month-end process of finalizing the accounts. With Cowork, the finance team could preview the close on demand instead of waiting for month end. The case study says this is why the team spotted shifts like rising costs sooner and reacted faster. These are results reported for Mercado Libre's own finance team.